A gardening advice app prints Claude's answers on screen while they are still being generated. Its developer has turned on server-side fallback in the Claude API, in which the server passes a refused request to another model. She worries that she must now hold back every answer until it is complete, just in case the model changes during a question about pesticides.

Holding the text back isn't necessary, because streaming and server-side fallback work together. An application that streams a Claude API response with server-side fallback can do three things:

1. Show the text as it streams.
2. Mark the point where another model takes over.
3. Find the model that answered.

The gardening app can therefore keep its live display, draw a small divider where the handover happens, and note the answering model beneath the reply.